**Q: In Claude Code, if I say no to something a subagent asks permission for, is that subagent finished?**

Not since Claude Code 2.1.0. That release, dated January 7, 2026, improved subagents, the helper agents run through the Task tool, so that they continued working after a permission denial. The purpose of the change was to let a subagent try alternative approaches once a request was refused. So denying one permission request is not the same as ending the subagent's task: it can carry on and attempt a different route. Run `claude --version` to confirm that you are on 2.1.0 or later.